Podcast layouts, talk shows, classrooms, game shows and branded meetings are the use cases that the Zoom plugin's guide, published in Anthropic's knowledge-work-plugins repository, gives for one Zoom Apps SDK feature. That feature hands the app the whole video area of a meeting: the placement of every participant's video, background images, and web content laid over the top. It is called immersive mode, and it belongs to the SDK's Layers API.